GDPval-AA covers knowledge work and Terminal-Bench 2.1 covers agentic coding. Anthropic cited these two industry benchmarks on July 24, 2026 as examples of tests on which one of its Claude model classes consistently places among the leading models. That class, which Anthropic positions as its powerful option for enterprise tasks that demand intensive reasoning, is Opus.